**We've ended our contract with a ticketing vendor. How do I get Claude to stop calling their API from Slack, and how fast does it take effect?**

Delete the credential from the Claude Tag Bundle that holds it. A Bundle stores the credentials Claude uses for outside services, and once one is deleted, the access it gave Claude ends within about a minute. You can do this with the Claude Tag API (beta, Claude Enterprise organizations only) using a key with `write:claude_tag`. A read-only credential has to be deleted in claude.ai.

There's no undo. Should you return to the vendor later, you'd add the credential again, which requires your own copy of the secret, since API responses never contain it. Deleting also leaves the secret valid at the vendor.